Hannah's chat prototype sends questions to Claude successfully, but she prints every message object whole, so the screen shows far more than the answer. She wants only the words of Claude's reply.

With a `ClaudeSDKClient` in the Python Agent SDK, the reply is collected after `await client.query(...)` by iterating over `client.receive_response()`. Two type checks narrow the stream down. The first keeps messages that are an `AssistantMessage`. The second loops over `message.content` and keeps each block that is a `TextBlock`, whose `text` attribute is what she prints.

```python
from claude_agent_sdk import AssistantMessage, TextBlock


async def ask(client, user_input):
    await client.query(user_input)
    async for message in client.receive_response():
        if isinstance(message, AssistantMessage):
            for block in message.content:
                if isinstance(block, TextBlock):
                    print(block.text, end="")
    print()
```

Here `client` is an already connected `ClaudeSDKClient`, and the final `print()` adds a new line after the response.